To make dollar figures match how a Claude Platform customer is metered, an agent run can be priced request by request: the earlier prompt counts as a cache read and the newly added tokens count as a 5-minute cache write. Calls to an advisor model, which the working model consults for guidance, are uncached and are costed from their recorded token counts. List prices apply throughout, and the unit is one attempt. That is the pricing method behind Anthropic's internal agentic-coding benchmark.